**`${CLAUDE_SKILL_DIR}`**

`${CLAUDE_SKILL_DIR}` is the path prefix that a Claude plugin skill uses in `SKILL.md` to refer to its own scripts. A skill can include code in a `scripts/` folder placed next to `SKILL.md`, and the instructions name each script by its path under this variable. A Python script called `total.py` that totals the amounts in a CSV file of receipts would be referenced like this:

```
python3 ${CLAUDE_SKILL_DIR}/scripts/total.py receipts.csv
```